**A slow test run and a quick lookup in the same response**

Take a repository assistant built on the Claude Messages API with two tools: `run_tests`, which takes minutes, and `list_packages`, which is quick. One response might ask for both. The application's loop then has to treat the calls differently, answering `list_packages` right away while it runs `run_tests` in the background as an async tool and sends that output later. Code that assumes one call per response, or that every call is async, won't handle this case. The name for several tool calls in one response is parallel tool use. The async part applies only to models that support async tools.